**Progress output of the Claude Cookbook RAG end-to-end evaluation**

The end-to-end evaluation in the July 2024 Claude Cookbook guide "Retrieval augmented generation" works through 100 questions and prints a running accuracy along the way. In the recorded summary-indexing run, with Claude 3 Haiku generating and Claude 3.5 Sonnet judging, the first checkpoint read:

```
Processed 10/100 questions. Current Accuracy: 0.8000
```

Early in that run the progress bar averaged roughly 4.5 to 6 seconds per question. Absolute values are expected to differ on current models.